**We want to roll out the Claude for Legal artifacts firm-wide. Is going through Anthropic's sales team our only option?**

No. Anthropic names two routes for planning a rollout of the Claude for Legal artifacts, the interactive legal tools it introduced on October 28, 2026. An organization can talk to Anthropic's sales team, or it can work with one of Anthropic's implementation partners. The partners Anthropic lists include Accenture, AnswerRocket, Caylent, Deloitte, KPMG, Lazer, Perficient, phData, Protiviti, Provectus, PwC, Sia Partners, and Tenex. Anthropic's partner directory has more information on each of them.